One freelancer using a bookkeeping assistant wants to drop the login for her invoicing server and connect a different account at the same address. Her other connections should stay untouched. The developer's first idea is to rebuild her whole set of logins from scratch.

Claude Managed Agents allows something narrower. Her logins are credentials in a vault, the collection associated with one end user (vaults are in beta, header `managed-agents-2026-04-01`). A single credential can be archived on its own:

```
POST /v1/vaults/{id}/credentials/{cred_id}/archive
```

This purges the secret payload. The credential key, which is either `mcp_server_url` or `secret_name`, remains visible, so the old record still shows what it was for. The key is also freed, so the developer can create a replacement credential with the same `mcp_server_url` for the new account.